**Reading (364, 546) in a response**

When Claude reports a button at (364, 546), the point lies 364 pixels from the left edge and 546 pixels from the top. The open question is which picture those pixels belong to. For a file small enough to stay within the model's limits, they belong to the file as sent to the Claude API. For a 1920x1080 screenshot on the standard tier (models other than Claude 4.7 and later), they belong to a 1456x819 downscale. In every case the reference is the image Claude processes.